**Keeping an agent quiet until you send it something**

To have an agent sit still after its pause ends, prepare two things on the self-hosted Claude Managed Agents server first. End every session's workflow runs and wait for them to drop off the list of open runs, since a run that finishes later can trigger a turn with no message. Pause or archive scheduled deployments you don't want, or they will launch sessions again. A coordinator's session may still run the agent's work immediately. Otherwise, after the unpause the agent's sessions await a message or an answer to an open custom tool or approval call.